**Compensation and blame stay with the business owner**

Deciding whether to compensate an upset customer, or who is at fault, belongs to the business owner. For that reason Claude is told not to draft the fix or an offer when a complaint arrives. Its task is to draft an acknowledgement, get that draft to the owner quickly, and flag the item in "needs you" so the owner really does follow up, for instance by making a promised call. This pattern for unhappy customers comes from the inbox-manager skill in Anthropic's Small Business plugin.